A network problem, timeout or other error can cut off a streamed Claude Messages API response partway through. With Claude 4.5 and earlier models, the text already received need not be produced a second time, because a new request can pick up where the stream stopped. This is the capture-and-resume strategy for error recovery. It does not apply to a stream using structured outputs or strict tools, which should be resent from the start.